**Handing one skill to coworkers**

Lucía, a sales operations lead, built proposal instructions for Claude that work well. Coworkers keep asking for them, and she has been emailing a ZIP file that each person uploads separately.

Her instructions are a custom skill, a folder with a `SKILL.md` file that Claude loads when a task matches. On Team and Enterprise plans, a single skill can be shared or published from Claude. She opens the skill from her skills at claude.ai/customize/skills/yours and uses the same two controls that a plugin has:

- **Share** works the way sharing a plugin with specific people does.
- **Publish to org** works the way publishing a plugin to the organization does.

Before using either, Lucía should reread her files. People she shares with should be able to read what the skill does, so its instructions and scripts should stay plain enough to review.